Claude Frontier Academy is built, according to Anthropic, from its own work deploying Claude inside the world's largest enterprises and the professional services organizations that serve them. Anthropic says the Academy trains people the way its own engineers learn and to the standard of those engineers. The aim is for participants to lead the hardest Claude work and spread those skills across their organizations.